The Zoom plugin's Contact Center Android runbook, kept in Anthropic's knowledge-work-plugins repository, carries a warning about versions: Zoom SDK and API names can drift from one version to another. It asks developers to validate current names against the docs or the raw docs before release. It also says to re-check the release notes for renamed or deprecated methods before upgrades. The raw docs it lists are at `raw-docs/developers.zoom.us/docs/contact-center/android/` and `raw-docs/marketplacefront.zoom.us/sdk/contact/android/`.